Kenji built an MCP server that remembers a draft order between tool calls. It works in one desktop app, yet in another client the draft vanishes after every single call, and he cannot find a bug in his code.

SEP-2567, the Model Context Protocol proposal created on 2026-03-11, describes this symptom. After more than a year in the spec, sessions had no consistent meaning across clients. Some clients scoped a session per tool call, some per application launch, some per page load, and almost none resumed one. A server author connected to an arbitrary client could not predict how long a session would last or what it covered, so the session was an unreliable place for application state. The fix in SEP-2567 is to have a tool return an explicit ID for the draft, which the model passes into each later call.